Eager to trim the cloud bill, a junior engineer at a digital-magazine startup proposes wiping the old secrets and servers today, now that the new connection between Claude and the article archive passed its test call. Half the editors haven't switched yet.

Retirement of a Claude Enterprise MCP tunnel marked "This is a beta tunnel" comes later and follows a fixed order. First, members connect to the new connectors, and an Owner then removes the custom connectors that point at the old domain. After that:

1. Stop every install of the old tunnel, using each install's own name.
2. Have an Owner archive the old tunnel, which is permanent.
3. Delete the old credentials for each install.

Deleting credentials is the final step, and the old tunnel has to be kept working until it's replaced.